**Q: Which accounting systems does report-builder read from? And what if two are connected?**

A: The report-builder skill in Anthropic's Small Business plugin reads from whichever ledger is connected: MYOB, NetSuite, QuickBooks, Xero, or Zoho Books. From the ledger it pulls P&L (profit and loss) lines, revenue, expenses, AR (accounts receivable) aging, AP (accounts payable), and class and location splits.

MYOB is narrower than that full list. It provides P&L, AR, and payables only, going three financial years back.

If two ledgers are connected, the skill has Claude ask the owner which one is the source of record, and the report's totals are taken from that one.